**A connector is listed but its tools are blocked**

After an update, a support agent sees the ticketing connector in Claude Desktop, yet its tools won't run. Another connector asks him to sign in again.

Both symptoms match changes that Claude Desktop v2.37337.1 (2026-10-13) made for third-party (3P) deployments. The first concerns `managedMcpServers`, the administrator's list of MCP (Model Context Protocol) servers. An entry with a malformed `toolPolicy` used to be dropped. The release changed that: the entry is kept with that tool, or every tool, blocked, and a configuration error is reported. The administrator should read the error and correct the `toolPolicy`.

The sign-in prompt is expected. OAuth-protected MCP connectors were changed to ask users to sign in again once after this update, and again whenever a connector's URL changes.